**Every on-call engineer on my team writes postmortems their own way, and review meetings open with an argument over who's writing it up. I've tuned /incident-response in Claude Cowork for myself. Does that help the others?**

It does once you share it. A customized `/incident-response` skill, adapted from the one in the Engineering plugin, carries your team's postmortem template, your severity definitions, and your blameless-language rules. Share it with your teammates and every on-call engineer writes the document the same way.

That also addresses your meeting problem. The review can start at "is this right" instead of "who's writing this up."